A grocery cooperative stores daily Claude usage numbers in a warehouse table and never reloads old rows. After hearing that some counts were corrected, its data engineer wants to reload as little as possible and asks which days are stale.

The answer depends on the metric. Three undercount fixes in the Claude Enterprise Analytics API were described on November 23, 2026, each with its own first day of data in UTC:

| Fix | Applies to data from |
|---|---|
| Web searches | November 17, 2026 |
| Connector users | November 19, 2026 |
| Project activity | November 20, 2026 |

The first two were already live, and the project fix was scheduled to go live on November 24, 2026. Counts already pulled for those days or later could change, so those rows are the ones to fetch again. Earlier days were not recounted, and reloading them recovers nothing from these fixes.